A video production platform has an assistant agent that kicks off lengthy rendering jobs through its tools. The team has decided the assistant should keep replying to editors while those jobs run, and the developer is looking for where to switch that on.

The switch belongs to session creation in Claude Managed Agents (beta). A session is an instance of an agent within an environment, and the feature is called async tools: the agent continues working and responding to messages while tool calls run. To enable it, set `async_tools` to `{"type": "enabled"}` in the create request. The value is an object with a `type` field.

In the Python SDK:

```python
session = client.beta.sessions.create(
    agent=agent.id,
    environment_id=environment.id,
    async_tools={"type": "enabled"},
)
```

Enabling it changes how the client answers tool calls, so "Async tools in Claude Managed Agents" is worth reading beforehand.